# Comparison: What Four Partners Said About the Claude API Skill

When Anthropic announced that CodeRabbit, JetBrains, Resolve AI, and Warp were bundling the claude-api skill, its goal was to put production-ready Claude API code in tools developers already use. The skill packages details about how to write Claude API code well. Each company gave a statement, and each stressed a different problem.

| Company | Problem it named | Benefit it claimed |
|---|---|---|
| CodeRabbit | Stale API knowledge causes production issues | Developers building agents meet fewer review-time surprises |
| JetBrains | Version-specific mistakes surface in cleanup rounds | An upgrade becomes a guided IDE workflow with a stronger first pass |
| Resolve AI | Engineers parse migration guides by hand and chase small API changes | Release to implementation takes a single guided pass |
| Warp | Developers leave the tool to look things up | Engineers stay in flow and ship faster |

CodeRabbit based its claim on volume. It said it reviews millions of PRs (pull requests) a week, and that the skill keeps Claude current as SDKs change.

JetBrains and Resolve AI both spoke about adopting new models. JetBrains said the guided upgrade applies to developers on JetBrains IDEs and Junie, while Resolve AI spoke about its own engineers taking up new model capabilities faster.

Warp's concern was reference lookup: "Developers shouldn't have to leave Warp to look up Claude API parameters or caching rules." With the skill built in, Warp said, that knowledge is already there.